# Worked example: finding where Claude apps gateway spend went

An administrator wants to know which groups and developers drove last month's spend through a Claude apps gateway. A key from `admin.read_keys`, which allows `GET` requests only, is enough.

**Step 1: break spend down by group.** The cost report needs gateway v2.1.317 or later. Its `starting_at` timestamp is required, and the range can extend up to 31 days from it.

```bash
curl -sS -G https://claude-gateway.internal.example.com/v1/organizations/analytics/cost \
  -H "x-api-key: $GATEWAY_ADMIN_READ_KEY" \
  --data-urlencode "starting_at=$START" \
  --data-urlencode "group_by[]=rbac_group_id"
```

Spend comes back in USD cents. A developer who belongs to several groups is counted in the row of each, so adding up group rows can overstate the total. Changing `group_by[]` to `actor` yields one row per developer. The report also takes `ending_at`, `time_bucket_width`, `actor_ids[]`, `rbac_group_ids[]`, `order_by`, `order`, `limit`, and `page`. Values in `actor_ids[]` and `page` travel in the query string, where a fronting proxy's access logs capture them.

**Step 2: compare spend with caps.** `GET /v1/organizations/spend_limits/effective` lists the resolved cap and to-date spend for each principal and period. To see whether anyone changed a cap recently, `GET /v1/organizations/spend_limits/audit` returns admin mutations newest-first and accepts `limit` and `after_id`.

**Step 3: consider how the requests were priced.** One developer sends very large prompts to Claude Haiku 5.5, whose list price rises for prompts over a token threshold. The gateway server runs Claude Code v2.1.293 or later, so each request over the threshold is charged wholly at the higher rate, with cache reads and cache writes counted alongside input tokens. Had a `pricing.overrides` row matched those requests, its rates would have applied whatever the prompt length, unless the row set `long_prompt`.